# Postmortem: a gain that belonged to the build

**Background.** A team was hill-climbing a Claude-powered documentation bot, changing it in rounds against a fixed eval. Their lever was the prompt for a generation step that builds a set of summaries, and the bot answers from those summaries. The build is stochastic: the same prompt can yield different summaries.

**What went right.** The baseline was taken properly. The unmodified app ran over the full eval set at the agreed rep count (repeats per prompt) and was recorded in `baseline/` and `_state.json`. Round 2 ran a week later, so the team scored a no-change control next to the candidate and compared against the control instead of the week-old baseline. That step matters because unchanged code often drifts a few points between measurement days.

**What went wrong.** The control reused the summaries already on disk and re-ran only the scorer. The candidate received freshly built summaries. Its 3-point lead therefore mixed the prompt edit with ordinary build variation. When a stochastic build sits between the lever and the score, the control has to re-run the build as well.

**Second finding.** The rebuilt control moved by more than the team's 2-point keep gate, the margin a change had to clear to be retained. A control re-run estimates the same-environment flip rate, meaning how often results flip with nothing changed, at no extra cost. A keep gate should not sit inside that noise floor, and this one did.

**Actions.**
- Controls now rebuild the summaries before scoring.
- The keep gate was moved outside the measured noise floor.
- The round 2 keep decision was withdrawn.